**Glossary: six terms for streamed tool calls in the Claude Messages API**

These terms apply to every streaming request in which Claude calls a tool. The one SDK detail below comes from the Anthropic Python SDK.

**`content_block_start`.** The event that opens a content block. For a `tool_use` block it carries `input: {}` and none of the tool's arguments.

**Placeholder input.** The `{}` in that opening event. It reserves the block's position in the content array, so code that reads it as the call's arguments finds nothing. Its type differs from that of the later deltas on purpose: the empty object marks the slot, and strings build the real value.

**`input_json_delta`.** The delta type, found inside `content_block_delta` events, that delivers the arguments after the block has opened.

**`partial_json`.** The string fragment in each such delta. A client joins the fragments in order and parses the joined text when the block closes at `content_block_stop`. With fine-grained tool streaming, which `eager_input_streaming: true` enables on a user-defined tool, the server sends fragments unvalidated and the joined text might not be valid JSON.

**Accumulator helper.** SDK code that does the joining, in SDKs that provide it. A Python program can print `event.partial_json` for each `input_json` event and later read `block.input` from the blocks of `stream.get_final_message().content`, reacting to fragments while the SDK assembles them. Accumulating by hand suits an SDK with no helper, or an application that wants full control over assembly.

**Tool result `content`.** What the application sends back to Claude about a call. It is not required to be JSON. When the input could not be parsed, placing the raw string in a JSON object under a single key is still worthwhile: Claude can tell without ambiguity that invalid JSON was received, and the original text survives for debugging.